An operations lead at a logistics startup adds each new engineer to the company's Claude organization by hand and wants the onboarding script to handle it. The Claude API's Create Invite endpoint fits, because it invites a user to join the organization by email. The script sends a POST request to `https://api.anthropic.com/v1/organizations/invites` with a JSON body naming the person and the role they will hold:

```json
{"email": "new.engineer@example.com", "role": "developer"}
```

The accepted roles depend on the organization type. Console and API organizations take `user`, `developer`, `billing` and `claude_code_user`, and `admin` cannot be assigned through the API. Claude Enterprise organizations take `user` and `managed`. On plans with a finite pool of purchased seats, the invite consumes a seat from the lowest tier with availability, and the request fails with a 400 error when no seat is free.